`transcripts_exempted_desktop` is an attribute of Claude Code's `claude_code.retention_sweep` OpenTelemetry event and requires Claude Code v2.1.248 or later. It gives the number of session transcripts that were past the retention period but that the retention cleanup sweep kept under the Claude Desktop and Cowork rule. These transcripts are not added to `files_past_cutoff`, the attribute for files older than the retention period that the sweep failed to delete.